A seventh-grade math teacher notices that his worksheets have no ruled lines under the explanation questions, while a colleague's third-grade sheets do. He wonders whether that is a mistake.

It follows the rules of the `k12-lesson-differentiation` skill, part of Claude for Teachers. Handwriting lines go only under full-sentence answers. In K–5 they appear by default; from grade 6 up they appear when the teacher asks for them. Students do their math work in open space, so a calculation gets no lines. A math task whose answer is a written response, however, follows the regular handwriting-line rules. When lines are drawn, the skill tells Claude to keep them all the same distance apart. The seventh-grade teacher can simply ask for lines, and they would go under the questions answered in full sentences.